As winter approaches, an epidemiologist at a state agency wants to look at illness in the population through more than one kind of signal: official disease tracking, wastewater monitoring, and data from Google. He also wants to know how common long-term conditions are. The PopHIVE Public Health Data plugin in the Claude marketplace includes four kinds of data that match the request. It has respiratory disease surveillance drawn from multiple CDC systems, wastewater monitoring, Google Health Trends, and chronic disease prevalence data. The respiratory surveillance comes from several CDC systems, which matters when he describes his inputs. He can add the plugin with the "Add to Claude" link on its marketplace page and reach all four kinds of data through that one plugin.